SEP-3392 (Final, created 2026-09-25) defines a maturity lifecycle for Model Context Protocol (MCP) extensions. An extension begins as Experimental and may move up to Beta. From Beta it either becomes Stable while remaining an extension, or is promoted into the core specification. Three things depend on the stage: which protocol changes are permitted, who has to approve those changes, and how much stability implementers can count on. The SEP records the design as accepted, and the current MCP specification governs later changes.